Prompt caching in the Claude API C# SDK lets the caller pick a cache lifetime of five minutes or one hour. Those choices are written `Ttl.Ttl5m` and `Ttl.Ttl1h`. Either one is assigned to the `Ttl` property on `CacheControlEphemeral`, the object that marks content for caching. The property is optional and may be left off.

```csharp
System = new List<TextBlockParam> {
    new() {
        Text = longSystemPrompt,
        CacheControl = new CacheControlEphemeral { Ttl = Ttl.Ttl5m },
    },
},
```